A sales manager wants a fresh start with his email assistant, because its drafts picked up a chatty tone from an earlier role. His home-made fix was to remove the add-in and install it again, yet the old conversations are still listed.

In Claude for Outlook, reinstalling the add-in does not remove chat history, and neither does switching between Claude add-ins. What works is clearing all chat history from Settings, which he can do at any time. That action deletes the local history and also what Claude has learned about his writing. Signing out of Claude in Outlook deletes both as well, so anyone who wants to keep their chats should know that before signing out. Clearing browser data empties the local store too. These steps affect only the local copy, not what Anthropic keeps.